Log out of all devices ends your Claude session, and an ended session erases what you entered in a custom Claude for iOS widget, such as counts, streaks, and lists. An expired session or signing out of Claude has the same result. You also lose those entries when you delete the Claude app, move to a new device, or delete the widget or its artifact. Custom widgets are Home Screen widgets Claude builds in a chat, in beta on the Pro, Max, and Ultra plans.